**Planning a migration: 900 new tag values and 3,000 Claude projects to tag. Roughly how many Admin API calls is that?**

Count on 3,900 writes. In the project tags beta, each request names one project or adds one value. That means 900 calls to Add Project Tag Value (`POST /project_tag_keys/{project_tag_key_id}/values`) and 3,000 calls to Update Project Tags (`POST /projects/{claude_project_id}/tags`). A single update can cover several tag keys, but only for its one project.

Every request to the project tag endpoints, reads included, counts toward your organization's Admin API rate limit. Plan the job's pace around that limit and include any lookups or retries in your estimate.